**Our Slack workspace's `environment_id` came back from Terraform starting with `ccpool_`. What is that?**

It is the identifier of a self-hosted runner pool. In the Anthropic Terraform provider's `anthropic_beta_claude_tag_slack_workspace` data source, the read-only string `settings.environment_id` can hold one of two kinds of value. A value that starts with `env_` is the environment Claude's sessions run in. A value that starts with `ccpool_` identifies a self-hosted runner pool. The prefix tells you which one you have. In both cases, the nearest settings level that sets `environment_id` decides the value.